**Q: We're cleaning up old Linear projects by script, and a teammate says to call `projectArchive`. Is that what we want? I'd also like to know how milestones work.**

Use `projectDelete(id)` instead, because `projectArchive` is deprecated in its favor. The linear-api skill reference in Anthropic's claude-tag-plugins repository pairs two mutations of the Linear GraphQL API for this job: `projectDelete(id)` moves a project to the trash, and `projectUnarchive(id)` restores it. Trashed items are recoverable for 30 days.

Milestones can be read in two ways. `projectMilestone(id)` fetches a single one, and `project { projectMilestones }` returns those of a given project. To add one, call `projectMilestoneCreate(input: {projectId, name, targetDate})`.